**Connecting Claude Desktop on 3P to Google Cloud with a service-account key file**

A single team running a proof of concept on Google Cloud's Agent Platform (formerly Vertex AI) can authenticate Claude Desktop on 3P with a service-account key. This is the simplest start, though it isn't advised for wide deployment. The app needs the location of the key file (like `/path/to/sa-key.json`), the project ID and a region such as `us-east5`, and a Vertex AI base URL may be added or omitted. No Google OAuth fields are shown. This set of fields applies when **Credential kind** in the **Vertex AI credentials** card is **Cloud vendor profile**.